MYOB and NetSuite are two of the ledgers that can run a close in month-end-prep, a skill in Anthropic's Small Business plugin. According to the skill's reference file `v2_sources.md`, MYOB supplies the profit and loss statement (P&L), accounts receivable and accounts payable balances, and sales totals. It has no bank balances, so the bank side comes from a statement upload. NetSuite supplies the P&L and register via reports and SuiteQL, and the file calls it common at the larger end of the segment.